**I launch throwaway Claude Code sessions from a script and don't want them filling my resume list. Is there a switch for that?**

Set the `CLAUDE_CODE_SKIP_PROMPT_HISTORY` environment variable before the session starts. It is an intentional opt-out for ephemeral scripted sessions: Claude Code writes no transcript or prompt history for a session started with it set, so that session won't appear in `--resume`, `--continue`, or up-arrow history.

Such a session shows this notice below the input box:

```text
Transcript saving is off — CLAUDE_CODE_SKIP_PROMPT_HISTORY is set · --resume will not find this session; if unintended, unset it and restart
```

When you set the variable on purpose, the notice is only a confirmation and needs no action.